A head of engineering at a subscription business is deciding who on his staff should try a new tool for looking into odd traffic. He has two fraud analysts, a handful of developers and a small security group, and he wonders whether it was built for only one of them.

The tool is the Fingerprint MCP Server, the connector that links Claude directly to Fingerprint's device intelligence platform. Its listing in the Claude marketplace names three audiences: fraud analysts, developers and security teams. All three of his groups are therefore intended users. According to Fingerprint's listing, the connector enables these people to investigate suspicious activity and understand traffic patterns more quickly. That speed claim is Fingerprint's own description of the benefit.